The "Protect against hidden instructions" guardrail includes a rule about scope: give Claude only the tools and data its task requires. It applies to non-promptable Claude offerings, whose products enforce limits on what end customers send or see. Hidden instructions can be carried in files, transcripts, and web pages. Narrowing the connected tools and data is paired with a second step, which is following Anthropic's guidance on indirect prompt injection.